Turning off web fetch and web search for a GitHub assistant built on Managed Agents takes two entries with `enabled: false`, while the auto permission policy goes in the default configuration. Under that policy a tool call may pause to await approval. These settings belong to `BetaManagedAgentsAgentToolset20260401Params`, which can be listed in `tools` next to an MCP toolset. The beta classes come from the Claude PHP SDK's `Anthropic\Beta\Agents` namespace. Before SDK 1.0.0, most `::with()` calls also require `type:`.

```php
use Anthropic\Beta\Agents\BetaManagedAgentsAgentToolset20260401Params;
use Anthropic\Beta\Agents\BetaManagedAgentsAgentToolsetDefaultConfigParams;
use Anthropic\Beta\Agents\BetaManagedAgentsAutoPolicy;
use Anthropic\Beta\Agents\BetaManagedAgentsMCPToolsetParams;
use Anthropic\Beta\Agents\BetaManagedAgentsWebFetchToolConfigParams;
use Anthropic\Beta\Agents\BetaManagedAgentsWebSearchToolConfigParams;

$agentToolset = BetaManagedAgentsAgentToolset20260401Params::with(
    defaultConfig: BetaManagedAgentsAgentToolsetDefaultConfigParams::with(
        permissionPolicy: BetaManagedAgentsAutoPolicy::with(),
    ),
    configs: [
        BetaManagedAgentsWebFetchToolConfigParams::with(enabled: false),
        BetaManagedAgentsWebSearchToolConfigParams::with(enabled: false),
    ],
);

$tools = [$agentToolset, BetaManagedAgentsMCPToolsetParams::with(mcpServerName: 'github')];
```